**Surely the transcript and the score are enough for approval?** Our Claude app writes plots to disk, and I'd rather not wire those into the `/claude-api build-eval` report.

They aren't enough when cases carry artifacts. Nobody can sign off on grading whose raw material they haven't read, and artifacts are part of that material: input PDFs or images, generated HTML, SVG or plots, and files the model wrote. Make them viewable before you ask for sign-off.

How depends on which `report.html` you have. With the full viewer, fill the `attachments` slots so the plots render in the Transcripts tab. With the lite report, name the artifact paths in your handover message so the reviewer can open them.